A time saving of half or more is what one customer said he could easily see from CoCounsel, Thomson Reuters' AI platform for legal and tax professionals. The estimate, phrased as "cutting the time in half, maybe even more," is his own expectation and came from Pete Mayolo, Owner and President of Mayolo and Associates. Anthropic quoted him in its case study on Thomson Reuters' use of Claude.